**`settingSources` and `setting_sources`**

The `settingSources` option in the TypeScript Claude Agent SDK, named `setting_sources` in Python, governs the filesystem locations from which Agent Skills (`SKILL.md` files) are loaded. After those filesystem settings load, the SDK discovers each skill's metadata at startup from the user and project directories. A skill's full content is loaded later, when Claude invokes that skill.

```python
options = ClaudeAgentOptions(setting_sources=["user", "project"])
```